BlazeSQL, listed in the Claude marketplace as the plugin Blaze SQL, connects to a range of databases and warehouses. According to the listing, these are Snowflake, BigQuery, Redshift, Microsoft SQL Server, Azure SQL Database, PostgreSQL, MySQL, AWS Athena, MariaDB, SQL Anywhere, Databricks, ClickHouse, Oracle and SAP HANA. The listing's short summary line names two further systems, Microsoft Fabric and Azure Synapse.